**How do I deploy the Model Builder managed agent from anthropics/financial-services?**

Set three environment variables, then run the deploy script from the template's directory, `managed-agent-cookbooks/model-builder`. The variables are `ANTHROPIC_API_KEY` and the URLs of two MCP servers, `CAPIQ_MCP_URL` for CapIQ and `DALOOPA_MCP_URL` for Daloopa.

```bash
export ANTHROPIC_API_KEY=sk-ant-...
export CAPIQ_MCP_URL=... DALOOPA_MCP_URL=...
../../scripts/deploy-managed-agent.sh model-builder
```

The script's argument is the agent's slug, `model-builder`. According to the repository's cookbook README, `deploy-managed-agent.sh` uploads the skills, creates the leaf workers, and calls `POST /v1/agents` with the resolved config.